**`auto`, `always_ask` and `always_allow` on custom tools**

`auto` and `always_ask` are permission policies that Claude Managed Agents added to custom tools on December 9, 2026. Under `auto`, the server checks each call. Under `always_ask`, you approve each call yourself. Either way, your application must run only the calls that are allowed. A third value, `always_allow`, began appearing in API responses for custom tools that have no policy. Because of that response change, update the `ant` CLI before your next `ant apply`.